Production services that already call Claude through established workspaces keep those workspaces and Developer API keys untouched when their organization moves a share of traffic to Zero Data Retention. On Claude Platform, that move is made by adding a workspace and configuring it for Enterprise Frontier Safeguards (EFS), which is in beta and open to eligible organizations. EFS covers every request to every model in the workspace where it takes effect, and creating the new workspace leaves the older ones and their keys as they are.